Customers of Elena's analytics product set up automatic Claude sign-in by copying a URL into her settings page and copying an ID back, and they sometimes mistype one. She would like a single button.

Express admin setup, part of Enterprise Managed Auth for connectors on Claude Team and Enterprise plans, provides it. It is optional but recommended. The customer's administrator clicks **Connect** in Claude's auto-connect setup and approves one consent screen. Claude then sends her server the issuer URL, which identifies who issues the signed identity assertions, and her server returns its tenant ID for the customer if it uses one.

It works for both kinds of assertion, those issued by the customer's identity provider and those issued by Claude. Elena adds it only after her server meets the authorization server requirements, such as validating assertions and finding the user.